A QA engineer notices something uneven in a Slack channel shared by two business units. For days Claude says nothing while people chat. Then a teammate types @Claude and gets "This channel is shared among several Claude workspaces, so Claude cannot respond here." The engineer wonders whether the app had been down until that moment.

The silence and the refusal fit one pattern. Claude Tag declines in a channel whose Enterprise Grid workspaces are paired to different Claude organizations, or when it can't confirm that they share one. It posts the refusal only when someone mentions Claude directly or addresses it in a thread it already joined. Other messages in the channel get no reply at all. To get answers, the team moves to a single-workspace channel or a DM.